Sixty reviewed test questions exist for a bike-share support bot built on Claude, and a trial on ten of them scored well. The developer is tempted to write that score down as the figure that future changes must beat.

In the claude-api skill's `/claude-api build-eval` workflow, that reference figure is the baseline number, and it comes from a full run of the whole input set against the model the developer cares about. The ten-question trial was the pilot, an early run that measures things like wall-clock time. It left fifty cases untouched, so the full sixty need to run now.

One exception saves a run. If the pilot already covered the whole set, its results are reused as the baseline. Had this developer's pilot included all sixty questions, no second pass would be needed before building the report.